Last week a landscaping contractor posted a crew lead job on LinkedIn. Now he wants to fix the location in that ad, pay to promote it, sort the people who applied, and close it once someone is hired. He asks whether the Claude plugin that he has heard about can do all this.

LinkedIn Hiring Pro cannot. The plugin, listed in the Claude marketplace, helps eligible LinkedIn members draft, review, and post one free job, and it has stated limits. It does not create paid or promoted jobs. It does not edit or close existing jobs. It does not manage applicants. Each item on the contractor's list falls under one of these limits: the location fix is an edit, the promotion is a promoted job, the sorting is applicant management, and the last step closes an existing job.